**Q: So with sec-default loaded, the plugins I install in Claude Code get no say at all over tool permissions, correct?**

No, they keep part of their say. On `tool.check`, the event that gives a tool call its permission verdict, any hook may answer any verdict. Where the sec-default mod is seated, a plugin a person installs never loosens a verdict, on any surface, but it may still tighten one, for example by answering a deny where the engine would ask. The rule against loosening has one exception, the plain prompt, meaning an ask that names nothing and that no host answers. Under some conditions a person's plugin can settle that prompt with an allow.